**Single-Cell RNA QC skill**

Single-Cell RNA QC is one of the five analysis skills in Anthropic's Bio-Research plugin. It performs automated quality control (QC) on scRNA-seq data, meaning single-cell RNA sequencing data, and follows scverse best practices in doing so. The skill supports files in `.h5ad` and `.h5` formats, applies MAD-based filtering, and produces comprehensive visualizations.